**Q: I assumed an "approachable" brand voice just means being as casual and simple as possible. Is that how Anthropic's brand-review skill treats it?**

No. The brand-review skill in Anthropic's Marketing plugin uses "Approachable" as its worked example of a documented voice attribute, and it rules that reading out. Under "We are", it lists friendly, clear, jargon-free, and welcoming to beginners and experts alike. Under "We are not", it lists dumbed-down, overly casual, or lacking substance.

Its sample sentences mark the boundary. An approachable line sounds like "Here's how to get started — it takes about five minutes." The counterexample is "Yo! This is super easy, even a noob can do it lol."